A deliverable that fails in a fundamental way traces back to a prompt that left out essential context, and the fix is to show Claude the missing context and request adjustments. A deliverable that is nearly there calls only for a description of the changes wanted. Starting over in that second case is the slower route in Claude Cowork, since Claude retains the conversation and can edit more quickly than it can regenerate.